During a code review, a team lead named Gustavo sees a pull request for his consultancy's Windows meeting tool. A junior engineer copied an old snippet for AI meeting summaries that relies on `IMeetingSmartSummaryHelper`, and Gustavo wants to leave a precise comment about what to use instead.

The partner-built Zoom plugin in Anthropic's knowledge-work-plugins repository has the answer in its singleton hierarchy guide. In the Zoom Windows Meeting SDK, `IMeetingSmartSummaryHelper` is deprecated. Its replacement is `IMeetingAICompanionSmartSummaryHelper`, obtained via `GetMeetingAICompanionSmartSummaryHelper()`.

Because the SDK is a tree of singletons reached by navigation, the helper comes from a controller, which in turn comes from the meeting service. The guide gives the full AI Smart Summary path:

```
IMeetingService → GetMeetingAICompanionController() → GetMeetingAICompanionSmartSummaryHelper()
```

Gustavo adds a related note: the guide also marks `IMeetingSmartSummaryController` as deprecated in favor of `IMeetingAICompanionController`.